A script that inventories a Claude Platform organization's workspaces with List Workspaces may come back missing the default workspace, even though that workspace always exists and has a `wrkspc_` ID like the rest. The omission is expected behavior, because the endpoint includes it only on request. To get the default workspace into the listing, send `include_default=true` with the List Workspaces call.